A concert listings site extracts the host city from promoters' free-form announcements. Its prompt ends with "reply only in JSON," and a pile of string-cleaning code digs the value out afterward.

Structured outputs on the Claude API fit this job: they get a response that follows a JSON schema you supply. The schema goes in `output_config.format` of the Messages API request, with `type` set to `json_schema` and the schema itself under `schema`:

```json
{
  "output_config": {
    "format": {
      "type": "json_schema",
      "schema": {
        "type": "object",
        "properties": { "city": { "type": "string" } },
        "required": ["city"],
        "additionalProperties": false
      }
    }
  }
}
```

This schema describes an object with one required string, `city`, and no other properties. The site reads the JSON from the response's last `text` block when `stop_reason` is `end_turn`. Under another stop reason, the JSON can be missing or incomplete.